`ok.Message` holds Claude's message for a successful request in the Message Batches API, where `ok` is the out variable filled when `item.Result.TryPickSucceeded(out var ok)` returns true. In the Anthropic C# SDK, its text is reached by projecting each content block to `b.Value`, keeping those of type `TextBlock`, and reading `Text` on each.

```csharp
if (item.Result.TryPickSucceeded(out var ok))
{
    foreach (var text in ok.Message.Content.Select(b => b.Value).OfType<TextBlock>())
    {
        Console.WriteLine($"{item.CustomID}: {text.Text}");
    }
}
```